**Q: Borderline case while grading my Agent Skill: the assertion says "includes a summary", and the output does have a "Summary" heading, but under it is one vague sentence. Technically that passes, doesn't it?**

Mark it FAIL. When grading Agent Skill evals, a PASS requires concrete evidence, and the output doesn't get the benefit of the doubt. Here the label is present but the substance isn't: a heading plus one vague sentence doesn't deliver what the assertion asks for.

An assertion is a verifiable statement about what the output should contain or achieve, so judge it on the content rather than on a matching title. Record the FAIL with evidence that references the output, noting that the section titled "Summary" holds only a single vague sentence.